A sales-email product runs a thin proxy that copies each client's incoming HTTP headers onto the request to Claude. The developer now needs every request to identify which client it was made for, and wonders whether the pass-through design needs a change.

It needs one. With Enterprise Frontier Safeguards (EFS), in beta on Claude Models on Google Cloud (Google managed), each end customer has a user profile, and the platform sends its ID on every request made for that customer. This lets an issue with one customer be isolated from the others. The ID travels in the `anthropic-user-profile-id` header:

```
anthropic-user-profile-id: uprof_011CZkZCu8hGbp5mYRQgUmz9
```

SDK users don't write the header by hand, since the SDK sets it from a parameter. In Python, that parameter is `user_profile_id` on `client.messages.create`. A platform that forwards end customers' headers must overwrite this header, so the proxy sets it from the client's stored profile ID.